Accuracy, completeness, legibility and timeliness are the four qualities of reported trial data for which the investigator is held responsible. The collecting itself falls to the clinical trial staff at the site, whom the site investigator supervises. This division of labor is sample wording that protocol authors may customize. It appears as example text under "Data Collection and Management Responsibilities" (10.1.9.1) in the NIH/FDA Phase 2 and 3 protocol template that the clinical-trial-protocol skill in Anthropic's anthropics/healthcare repository uses.